**Q: When Claude Academy's AI Fluency course says "builder", does that just mean the person who implements the thing?**

No, the role is wider than implementation. In Claude Academy's "AI Fluency for builders" course, builders own the full arc from customer problem to shipped solution. The arc starts with the problem a customer has and ends with the solution that ships. The course names product people, designers and makers as its builders.

You can see this scope in the first lesson's exercise. It asks you to name the product you are building, its users and the problem it solves, and then to state what you are personally responsible for shipping.